**Claude for Financial Advisors and independent RIA practices**

Claude for Financial Advisors comes configured for an independent practice, Anthropic says, to fit how Registered Investment Advisors (RIAs) run. By Anthropic's account, the connectors, workflows and approval steps that a firm needs are ready on day one, with a guided path to help every advisor use it. Workflow activity can also be documented to support the firm's recordkeeping and oversight.